`client.Beta.Sessions.Events.ListAutoPaging` returns an auto-paginating iterator over the past events of a Claude Managed Agents session. In the Go SDK's reconnect pattern it runs right after `StreamEvents` has opened the stream. Each `history.Next()` advances the iterator, `history.Current().ID` goes into a `map[string]struct{}`, and `history.Err()` is checked at the end.

```go
stream := client.Beta.Sessions.Events.StreamEvents(ctx, session.ID, anthropic.BetaSessionEventStreamParams{})
defer stream.Close()

seenEventIDs := map[string]struct{}{}
history := client.Beta.Sessions.Events.ListAutoPaging(ctx, session.ID, anthropic.BetaSessionEventListParams{})
for history.Next() {
    seenEventIDs[history.Current().ID] = struct{}{}
}
if err := history.Err(); err != nil {
    panic(err)
}
```